**Planning around the MCP Registry's preview status**

Nadia runs platform engineering at a logistics company. Her team wants to list its hosted shipment-tracking server in the MCP Registry, where Model Context Protocol (MCP) servers are published, and she must tell her manager how stable that listing will be.

Her honest answer is that the MCP Registry is currently in preview. Until it reaches general availability, breaking changes may occur, and so may data resets. Nadia therefore writes in her plan that neither the Registry's present behavior nor its stored data is guaranteed to stay as it is.

When one of her engineers later hits a problem while publishing, Nadia points him to the place where Registry problems are reported, the GitHub issue tracker at https://github.com/modelcontextprotocol/registry/issues.